An engineering director has four jobs that keep slipping: an old codebase, a backlog of vulnerabilities, a slow experiment cycle and an audit. She wants to know which of them suit an autonomous agent.

Anthropic describes Claude Managed Agents as ideal for long-running, complex work that spans many systems. For Claude Managed Agents for Amazon Bedrock, announced in public preview, it names four kinds of agent that developers can build:

- Modernizing legacy systems: rewrite codebases in a new language, refactor logic, or replace outdated APIs.
- Protecting against threats: manage incidents, patch vulnerabilities, and write detection rules.
- Speeding up research: run experiments, analyze the results, and iterate until they reach the target.
- Running audits: gather evidence, test controls, and report what needs to be fixed.

Each of the director's four jobs matches one of these uses, and her developers would build the agents.